**Q: We're splitting Claude API consumption across teams. I can break usage down by model, but can I also see the workspace and tier on the same row?**

Yes. The `group_by[]` array parameter on the Admin API's `usage_report/messages` endpoint takes several dimensions in one request. List model, service tier and workspace together, and each result in the response carries `model`, `service_tier` and `workspace_id` fields describing the combination it counts. In Python, with `response` as the parsed JSON from a call made with an Admin API key (`sk-ant-admin...`):

```python
params["group_by[]"] = ["model", "service_tier", "workspace_id"]

for bucket in response.get("data", []):
    for result in bucket["results"]:
        print(result.get("model", ""),
              result.get("service_tier", ""),
              result.get("workspace_id", ""),
              result.get("output_tokens", 0))
```

If your teams use separate workspaces, `workspace_id` lets you attribute the token counts to each one.